**Q: What is Claude supposed to say once a report-builder run is finished?**

Very little. The report-builder skill in Anthropic's Small Business plugin asks for one line saying that the report ran and the definition is saved. Claude then offers the single most relevant next step, with at most two others nearby, for a maximum of three offers. An offer that the owner declined in that session is never repeated.

The skill names three follow-ups:

- `/report-pack` wraps the report in context on a cadence ("The weekly pack, on schedule").
- `business-pulse` gives the picture around the numbers ("How's the business doing?").
- `cash-flow-snapshot` applies when the report raised a cash question ("Cash forecast").